Having once upgraded a Messages API integration, the author of a knitting-pattern converter expects to revisit output limits, reasoning settings and history handling when moving the agent to a new Claude model. The agent now runs on Claude Managed Agents (beta), and the author wonders which of those chores remain.

None of those three do. Claude Managed Agents manages `max_tokens` (`maxTokens` in Java and PHP, `MaxTokens` in C# and Go), `thinking` (`Thinking` in C# and Go) and the conversation history, so they aren't changed for a new model.

The text that the developer wrote does need review. Using the new model's prompting guide, draft changes to three things: the agent's system prompt, its skills, and the messages that the app sends. Try the drafts on a copy of the agent, then include any prompt changes in the same update that sets the new model. The model's migration guide explains how its behavior differs.